Trade Ideas is the final, optional part of the note template in the morning-note skill from Anthropic's anthropics/financial-services repository. Each idea is labeled long or short and names the company, then gives a 1-2 sentence thesis plus a catalyst, and carries a risk line stating what would make it wrong. The template reads:

```
**Trade Ideas** (if any)
- [Long/Short] [Company]: 1-2 sentence thesis + catalyst
- Risk: What would make this wrong
```